**Epic's Seth Hain: first advice for execs new to AI?**

Spend time using it yourself. Asked by Anthropic's Jonathan Dahlberg at "The Briefing: Enterprise Agents" what he would tell enterprise leaders who were just getting started, Hain, Epic's SVP of R&D, put this first: "Leaders need to be spending time in it." He added that if they were not, that needed to change "right now," and that the time should be spent personally as well as at work. Earlier in the same conversation he had described Epic devoting an entire Friday afternoon meeting of its development leads to hands-on experience with the tools.